Files API uploads, Batch API results, code execution containers, and Claude Managed Agents sessions share a trait: each is data a Claude Platform feature keeps for its own purposes. Such data lies outside Enterprise Frontier Safeguards (EFS), the beta Zero Data Retention offering, and arising inside a Messages API request doesn't bring it in. What EFS does cover is the Messages API requests themselves, for any model, provided the workspace has been configured for EFS.